`part_revision` and `routing_mismatch` are columns on the `routings` tab of the claude-for-manufacturing consolidated dataset. `part_revision` is the revision the routing was written for, and null does not mean "current": such a routing is reported as revision-unknown and never assumed to match the drawing. `routing_mismatch` is `no_matching_part` when the routing's part is not in the item master (mismatch class 1), `revision_mismatch` when the routing is for a revision other than the one being quoted or held as current (class 4, no automatic fix), and null when neither applies.